A freelancer maintaining a recipe app finds three differently dated page-reading entries across a client's services. He wants one shared block of settings that caps page size and call count in all of them.

Those entries are versions of the web fetch tool in the Claude Messages API: `web_fetch_20260209`, `web_fetch_20260309` and `web_fetch_20260318`. Each goes in the `tools` array with the name `web_fetch`. All three accept the optional fields `allowed_callers`, `allowed_domains`, `blocked_domains`, `cache_control`, `citations`, `defer_loading`, `max_content_tokens`, `max_uses`, `strict` and `url_sources`, so settings built from that list carry across them:

```json
{
  "type": "web_fetch_20260309",
  "name": "web_fetch",
  "max_uses": 5,
  "max_content_tokens": 20000
}
```

`max_content_tokens` limits the tokens that web page text takes up in the context. The limit is approximate and does not apply to binary content such as PDFs. Citations are disabled by default.